Puppy owners return to the same chat in a dog-training app day after day. An engineer plans to move the breed guide out of the top-level instructions and assumes that relocating text is harmless because nothing was reworded.

For Claude API conversations already under way, the move is still an edit to `system`, and the same goes for content moved out of `tools`. The safe rollout stores the exact `system` and `tools` bytes that each conversation began with, keeps sending those bytes to it, and gives the new bytes to new conversations only.

If the app cannot do that, expect two consequences at deploy time. Each in-flight conversation takes one cold prompt-cache miss. And where the preserved-thinking check is enforced (it binds the model's thinking blocks to the conversation that produced them), those conversations are rejected until their thinking blocks are dropped.